**Could you sketch the logic for growing a Managed Agents preview and then swapping in the final message? Python, no helper.**

In Claude Managed Agents (beta), `event_start.event.id`, each `event_delta.event_id` and the buffered `agent.message`'s `id` share one value, so matching is direct. Note the `id` at the start, append each fragment under `(event_id, delta.index)`, and drop the preview once the buffered message arrives. Here `stream` was opened with `event_deltas=["agent.message"]`:

```python
previews = {}
for event in stream:
    match event.type:
        case "event_start":
            previews[event.event.id] = {}
        case "event_delta":
            blocks = previews.setdefault(event.event_id, {})
            i = event.delta.index
            blocks[i] = blocks.get(i, "") + event.delta.content.text
            print(blocks[i])
        case "agent.message":
            previews.pop(event.id, None)
            print(event.content)
        case "span.model_request_end":
            previews.clear()
```

The first delta for an index creates its entry. The last case closes previews whose buffered event never came.